# Which opt-out variable do you need? Claude Code 2.1.361

Four behaviors that Claude Code 2.1.361 (January 6, 2027) introduced or extended can each be turned off with an environment variable. Two of the variables take `1` and two take `0`, so match the value as well as the name.

**You manage `PATH` yourself.** `claude install` on Linux, Windows and macOS was changed to add `~/.local/share/claude/bin` to `PATH`, which makes `claude` work in a new terminal. To opt out:

```bash
CLAUDE_CODE_INSTALL_SKIP_PATH=1 claude install
```

**You do not want work to continue past an unanswered prompt.** In auto mode in the terminal, a prompt for a symlink write that sat idle for 4 minutes began leading Claude to do the rest of the work first and ask again afterward. `CLAUDE_CODE_DISABLE_AWAY_TIMEOUT=1` turns that off.

**You do not want invisible characters spelled out.** The display of invisible characters as `U+` codes was extended to Bedrock, Vertex AI, Foundry and gateways. `CLAUDE_CODE_SHOW_HIDDEN_CHARACTERS=0` disables it.

**You do not want tool calls streamed while they are written.** On the Claude API, long tool calls were improved to stream even where feature flags don't load, such as with telemetry off. On Microsoft Foundry, long file writes, edits and commands began showing progress as Claude writes them. One variable covers both: `CLAUDE_CODE_ENABLE_FINE_GRAINED_TOOL_STREAMING=0`.